**Q: Here's a strange one. On my work machine `/mytool` still runs in Claude Code, but `/mytool:deploy`, the agents and the hooks are all gone, and I can't find an error anywhere. What would cause half a plugin to load?**

That pattern fits a skills-directory plugin blocked by your administrator's managed settings. When Claude Code skips a plugin folder in `~/.claude/skills/` or a project's `.claude/skills/` for that reason, neither `/plugin` nor `claude plugin list` shows the plugin or an error. Its `/<name>:<skill>` commands, agents, hooks and MCP servers are all absent.

What survives is a `SKILL.md` at the folder's root, which loads as a plain skill unless skills are one of the locked kinds. That keeps `/<name>` working, and the **Installed** tab of `/plugin` shows it under **Skills**.